**Q: I archived a workspace and now see `org_external_storage_draining`. Is our bucket being emptied right now?**

No, the existing data stays until it expires. External Storage is a bucket that your organization owns and has registered. The Claude Compliance API records `org_external_storage_draining` when the workspace update or archive that detached the storage left no workspace using it.

Two things follow. Once that detach takes effect, no new data goes to the storage's bucket. The data already in the bucket is kept until it expires. Draining is also distinct from deletion, which the feed at `GET /v1/compliance/activities` records separately as `org_external_storage_deleted`.